After each weekend, an amateur football league's Ruby script has Claude write up the standings from a scores feed. If the feed breaks, the organizer prefers an aborted run to a report built on missing data.

By default the Ruby SDK's tool runner (beta) passes tool errors to Claude. Stepping it with `next_message` allows a check first, because the turn's results are then the last entry in `runner.params[:messages]` and still unsent.

```ruby
loop do
  message = runner.next_message
  break unless message

  tool_results = runner.params[:messages].last
  if tool_results && tool_results[:role] == :user && tool_results[:content].is_a?(Array)
    tool_results[:content].each do |block|
      if block[:type] == :tool_result && block[:is_error]
        raise "Tool failed: #{block[:content]}"
      end
    end
  end

  break if message.stop_reason != :tool_use
end
```

Raising stops the loop. Replacing `raise` with a `logger.error` call records the failure and lets Claude handle it. The last `break` exits once Claude stops requesting tools.